**Q: What information comes with each finding in a Claude Security plugin report?**

In `CLAUDE-SECURITY-RESULTS.md`, the Claude Security plugin for Claude Code heads each finding this way:

```markdown
### F1 — <title> (HIGH, confidence medium)
```

Impact comes first because it decides priority. Where gives the file and line, the function and the CWE id. Link to the change appears only on changes or commit scans. What names the untrusted source, the dangerous operation and why nothing in between stops it. Exploit scenario is a concrete walk-through of what the attacker sends, what happens and what they get. Preconditions lists what must be true. Fix targets the root cause at the sink, not a patch at one caller. Verification reports `<n>/3 lens verifiers confirmed`.